**Questions and Answers: Access to and Control of Project Messaging in Claude**

*What does "messaging between projects" mean?*
It is a capability of Projects in the Claude apps through which one of a user's projects can message the same user's other projects. It is relevant to people who run more than one project.

*Which plans include it?*
Anthropic offers it in beta on the Pro, Max, and Ultra plans. The Claude changelog gives the account type for the feature as Individual.

*Is the feature final?*
No. Messaging between projects is a beta, and Anthropic says that it may change during the beta period.

*Is the user asked when projects start messaging?*
Yes. When a project messages another project for the first time, a permission request appears with the options "Allow once" and "Always allow."

*How is messaging turned off?*
The control is in project settings. A user who wants messaging off for a given project turns it off in that project's settings.

*How do the permission request and the setting differ?*
The request is presented to the user at one moment, the first time a project messages another project. The setting is something the user goes to in order to turn messaging off for a particular project. Both belong to the beta on Pro, Max, and Ultra, which Anthropic has said may change.